Ten tools make up the tool list of one form-building plugin in the Claude marketplace. Seven have names that begin with `get_`: `get_document`, `get_entry`, `get_entry_views`, `get_entries_in_view`, `get_file`, `get_form_schema` and `get_forms`. The remaining three are `manage_entry`, `set_form_availability` and `provide_mcp_server_feedback`. The plugin that lists them is Cognito Forms, whose tagline is "Create forms, analyze submissions, and download files".